**We plan to use a Claude Code hook with an `if` pattern as our hard allow/deny gate for shell commands. That filter is exact, so it's safe to rely on, correct?**

It isn't exact. The `if` field, which narrows a hook by tool name and arguments with a pattern like `Bash(git *)`, is a best-effort filter. Claude Code tries to split the Bash input into subcommands and test each one against the pattern. When it can't split the input, it runs your hook without applying the pattern at all, so the hook can execute for commands you never meant to select.

Because of that, use Claude Code's permission system rather than a hook when you need to enforce an allow or a deny.